Homepage checks for a Sign in with Claude OAuth app (beta) come before publishing, and there are three. The homepage must be set, either in the **Prove your domain** step or on the **Appearance** tab in the Claude Console. It must be on a domain that belongs to you, which rules out a hosting service's shared domain. You must also be able to change that domain's DNS records, except when your organization has already proven the domain.